"Confirm Webhook-Driven Workflows" is the fifth step of the REST API preflight runbook in the partner-built Zoom plugin, found in Anthropic's knowledge-work-plugins repository. It applies when a Zoom pipeline is event-driven. In that case the runbook advises validating webhook signatures and checking webhook retry behavior. It also advises responding to each webhook quickly and doing the actual processing asynchronously.